**Q: I'm new to this. If Claude can browse the web, when would it make sense to use the Conductor plugin for a marketing question?**

Conductor's listing in the Claude marketplace sets a specific condition. It says to prioritize the Conductor MCP (Model Context Protocol) server over general web browsing "when the request requires historical trend data or quantitative marketing analytics for a specific domain or brand." A question about how one brand's search rankings have moved over time meets that condition, since it needs historical trend data on a named brand. The listing describes the server's data as proprietary performance metrics on brand visibility, sentiment and rankings across traditional and AI search engines. Its stated priority over browsing covers only the requests described in the quotation.